**Tools for creating, fetching, listing, and deleting notes in MeisterTask**

Creating and deleting notes are covered by tools named `mt_notes_create` and `mt_notes_delete`. Two tool names refer to getting notes, `mt_notes_get` and `mt_notes_batch_get`. Four more end in `_list`: `mt_notes_list`, `mt_notes_children_list`, `mt_notes_favorites_list`, and `mt_notes_groups_list`. All eight appear in the Claude marketplace tool list for the MeisterTask MCP server, through which an authorized AI assistant works with a user's MeisterTask workspace.